A string that Claude should answer from and cite is sent as a document next to the question, both in one user message. With the Anthropic C# SDK, the two blocks share a `List<ContentBlockParam>`: the question is a `TextBlockParam`, and the string goes in a titled `DocumentBlockParam` with citations enabled. The string itself is the constructor argument of `PlainTextSource`.

```csharp
new UserMessageParam
{
    Content = new List<ContentBlockParam>
    {
        new DocumentBlockParam
        {
            Source = new PlainTextSource("The grass is green. The sky is blue."),
            Title = "My Document",
            Citations = new CitationsConfigParam { Enabled = true },
        },
        new TextBlockParam { Text = "What color is the grass?" },
    },
}
```